**One tool for summaries, data analysis and content extraction from PDFs**

A project might need a short summary of one PDF, analysis of the data in another, and a specific piece of content pulled from a third. Those files could contain prose, pictures, charts, tables and meaningful formatting. All three tasks can go to Claude through the Claude API, because its PDF processing understands each of those kinds of content. For getting information out of PDF documents, Claude essentially works as a single solution.